# How to Count Claude Tokens on Google Cloud (Google Managed) with curl

This procedure uses the Claude Token Count API, which reports the input tokens of a Message without creating that Message, through the Google managed route on `aiplatform.googleapis.com`.

1. **Set the project.** Put your project ID in `ANTHROPIC_VERTEX_PROJECT_ID`. The example URL uses `locations/global`.
2. **Leave the model name out of the URL.** The segment after `publishers/anthropic/models/` is `count-tokens:rawPredict`, and the path stops there. It has no `/v1/messages/count_tokens` ending.
3. **Name the model in the JSON body.** Write `"model": "claude-opus-5-5"` to say which model the count is for.
4. **Move the API version into the body.** Add `"anthropic_version": "2026-10-21"`, spelled with an underscore. The example for this route sends no `anthropic-version` header.
5. **Authenticate with gcloud.** The `Authorization` header carries a bearer token printed by `gcloud auth application-default print-access-token`.

The complete command:

```bash
curl https://aiplatform.googleapis.com/v1/projects/$ANTHROPIC_VERTEX_PROJECT_ID/locations/global/publishers/anthropic/models/count-tokens:rawPredict \
    -H 'Content-Type: application/json' \
    -H "Authorization: Bearer $(gcloud auth application-default print-access-token)" \
    -d '{
          "anthropic_version": "2026-10-21",
          "model": "claude-opus-5-5",
          "messages": [{"content": "Hello, world", "role": "user"}]
        }'
```

Step 4 is where this route departs from its neighbors. The examples for Google Cloud (Anthropic managed) and Microsoft Foundry declare the version with the header `anthropic-version: 2026-10-21`. Step 5 is shared with one of them: the Anthropic managed Google Cloud route on `claude.googleapis.com` uses the same gcloud bearer token and also has `locations/global` in its example URL.